**When to discard a fallback credit token**

Fallback credit, a Claude Platform beta (`fallback-credit-2026-07-01`), has two retry forms: resending the original body, or appending the partial response as an assistant message. Neither form redeems the token when server tools ran and the request also set an output format or forced a tool. The token should then be discarded. Retrying without it is not free of side effects, since those server tools run again and are billed again, so the caller should be shown the cost or the error.